**The Bash tool on Windows in Claude Code 2.1.287**

The Bash tool received two Windows-specific changes in Claude Code 2.1.287. First, a startup warning now appears when denying the Bash tool also turns off the PowerShell tool, which leaves Claude with no shell tool. Second, the Bash tool became faster, because a subshell that ran before every command was removed.